Dmitri, a backend engineer at a recruiting startup, enters his server's address in Zoom so it can receive events, but Zoom will not accept it, even though his server replies with a friendly success message. The Zoom plugin for Claude, in Anthropic's knowledge-work-plugins repository, explains in its Team Chat troubleshooting guide that webhook URL validation fails when the response format is wrong. The endpoint has to return a JSON object with two fields, `plainToken` and `encryptedToken`, where `encryptedToken` is an HMAC-SHA256 hash. The guide's correct shape is:

```javascript
{
  "plainToken": "xyz123",
  "encryptedToken": "hmac_sha256_hash"
}
```

Dmitri's current reply matches the guide's example of a wrong response:

```javascript
{ "success": true }  // Wrong!
```

He changes his validation handler to return the two token fields instead.